**Where a tool's code goes when moving to the Claude SDK tool runner**

A developer who already dispatches tool calls by hand in TypeScript has lines like these inside a switch statement, where `getWeather` is a lookup function in the application:

```typescript
case "get_weather":
  return getWeather(input.city);
```

Moving to the beta tool runner in the Claude TypeScript SDK, which handles the tool use loop internally, does not require rewriting `getWeather`. The identical call moves into the tool's own definition and executes whenever Claude requests that tool. The place for it is the `run` function passed to `betaZodTool()`:

```typescript
run: async ({ city }) => getWeather(city),
```